Two copies of the TypeScript Agent SDK's classes and state end up in one process when its code imports from both SDK entry points, since each is its own bundle. The rule is one entry per process. An app that bundles the SDK with its dependencies picks `@anthropic-ai/claude-agent-sdk/core`, and an app that needs an export missing from `/core`, such as `InMemorySessionStore`, picks the root, `@anthropic-ai/claude-agent-sdk`.